Before citing any numbers in a client deck, an agency strategist asks a basic question: where do these opinions from young people actually come from? He has been looking at results from the Cafeteria connector for Claude and needs one line on how the answers were gathered. Cafeteria collects its answers from young consumers, a group it calls Gen Next, and it does so through short question sessions in the Cafeteria app. The mention counts, demographic breakdowns and quoted responses that the connector returns in Claude come from that pool of responses, restricted to what his organization has access to. His methodology note can therefore say that the data consists of Gen Next answers given in short in-app question sessions run by Cafeteria.